`/loop` is a Claude Code command that re-runs a prompt on an interval. The Claude Code team's example watches a pull request:

```
/loop 5m check my PR, address review comments, and fix failing CI
```

Because `/loop` runs on the user's computer, turning the computer off stops it. A user who wants to move the loop to the cloud can do so by creating a routine with the `/schedule` command.